Seeing `Created tag secrets-vault--v2.1.0` in your terminal means a Claude Code plugin release tag was made. Whether it reached the remote shows in the rest of the output: `Pushed to origin` appears when you passed `--push`, while a printed `git push` command means you omitted the flag and still need to push by hand. These messages come from a successful run of `claude plugin tag`.